**Lab exercise: read the vault's SKU, then create a Claude CMEK key to match**

*Objective.* Use the Azure CLI or Cloud Shell (Bash) to inspect an Azure Key Vault and create a customer-managed encryption key (CMEK) for Claude Platform or Claude Enterprise.

*Part 1.* Always begin with the vault check:

```bash
az keyvault show --name <your-vault-name> \
  --query "{sku:properties.sku.name, rbac:properties.enableRbacAuthorization, purge:properties.enablePurgeProtection, pub:properties.publicNetworkAccess, net:properties.networkAcls.defaultAction, ipRules:properties.networkAcls.ipRules, uri:properties.vaultUri, tenantId:properties.tenantId}"
```

Write down `uri` (the vault URI) and `tenantId`. Confirm that `rbac` and `purge` are `true` and that `pub` is `"Enabled"`, then look at `sku`.

*Part 2.* Select key flags that the SKU permits:

- `"premium"`: `--kty oct-HSM --size 256` for hardware-protected AES, `--kty RSA-HSM --size 3072` for hardware-protected RSA, or `--kty RSA --size 3072` for software-protected RSA.
- `"standard"`: software-protected RSA only, with `--kty RSA --size 3072`.

RSA keys of either kind must be 3072-bit or larger.

*Part 3.* Create the key. The version below is for AES in a Premium vault; replace the `--kty` line for RSA.

```bash
az keyvault key create \
  --vault-name <your-vault-name> \
  --name <your-key-name> \
  --kty oct-HSM --size 256 \
  --ops wrapKey unwrapKey \
  --tags anthropic-org-<ORGANIZATION_UUID>=true
```

*Check your understanding.* What do the last two flags do? `--ops wrapKey unwrapKey` confines the key to wrapping and unwrapping, and `--tags` attaches the organization tag, which contains your Anthropic organization ID in lowercase. Give the key a name that is new to the vault.